# The Events tab of the MCP Inspector web client

An MCP server can declare the Events extension, identified as `io.modelcontextprotocol/events`, to offer event types that clients subscribe to. The MCP Inspector web client devotes a tab to it. Of the two protocol eras, legacy and modern, only a modern-era connection to a declaring server shows the tab, because the client never sends `events/*` on a legacy connection. The tab has four parts, which follow an event from catalog to delivery.

**Event types** presents the result of `events/list`. Each type comes with its description and the delivery modes it supports. A type excluded for invalid `x-mcp-header` annotations is still listed, together with the reason.

**The subscribe form** describes one type through its input schema, its payload schema and the headers its requests carry. It offers an argument form and a delivery-mode picker with poll, push or webhook, restricted to what the type supports, plus options for the selected mode. When its contents match a subscription already running, **Subscribe** turns into **Unsubscribe**.

**Subscriptions** gives every subscription a card showing its mode, its state and the current cursor. The card counts six things: events, gaps, errors, reconnects, duplicates and invalid payloads. **Stop**, **Resume** and **Remove** control the subscription, and **Filter Log** limits the log to it.

**Occurrences** is that log, ordered newest first. Payloads are displayed as inert JSON text, each with a badge reporting validation against the payload schema. Markers for gaps, errors, reconnects and terminations are interleaved with the events, so a reader can see where in the stream a problem happened rather than only how often.